**Worked example: a federation rule for an AKS pod calling the Claude API**

A team runs an inference worker on Azure Kubernetes Service (AKS) with Entra Workload Identity and needs a federation rule, the Anthropic resource that matches a Microsoft Entra token's claims and targets a service account. The team decodes a v2.0 Entra token fetched from inside the pod and notes three claims: `aud`, `oid` and `tid`. It can enter the values in the Claude Console (Workload identity page at `platform.claude.com/keys/workload-identity`, **Connect workload**, **Microsoft Entra** tile, which also creates the issuer and service account) or send them to the Admin API.

```json
{
  "name": "azure-inference-worker",
  "issuer_id": "fdis_...",
  "match": {
    "audience": "<APP_ID>",
    "claims": {
      "oid": "9f8e7d6c-1a2b-3c4d-5e6f-...",
      "tid": "<TENANT_ID>"
    }
  },
  "target": {
    "type": "service_account",
    "service_account_id": "svac_..."
  },
  "workspace_id": "wrkspc_...",
  "oauth_scope": "workspace:developer",
  "token_lifetime_seconds": 600
}
```

The `oid` entry is the managed identity's object ID, and `tid` is the Entra tenant ID. For v2.0 tokens, `audience` holds `<APP_ID>`, the client ID GUID of the app registration that represents the Claude API audience. The team copies it exactly from the decoded `aud`.

A second client ID exists in this setup and does not belong in `audience`. `AZURE_CLIENT_ID`, injected into the pod by the workload identity webhook, is the managed identity's client ID and names the caller. `<APP_ID>` names the audience and also appears in the scope `api://<APP_ID>/.default`. The two are never interchangeable.

With `token_lifetime_seconds` at `600`, the Anthropic access token lasts 600 seconds. The field leaves the Entra token untouched, and the SDK refreshes the access token on its own.